**Welcome note for an engineer joining the document-export team**

Hi Tomás, this note explains how our Python service gets Claude to write Word files.

We rely on pre-built Agent Skills, which Anthropic provides in the Claude API to give Claude specialized expertise in tasks such as creating documents. Every export goes through three stages. We send a Messages API request that names a Skill and turns on code execution, we pull a file ID out of the response, and we hand that ID to the Files API to fetch the finished file.

Most of your early work will be on the first stage, which involves three arguments.

The Skills themselves go in `container`. Its `skills` list decides which Skills Claude is allowed to use, and each item in the list is a small object. Ours looks like this:

```python
container={
    "skills": [{"type": "anthropic", "skill_id": "docx", "version": "latest"}]
},
```

Next comes `tools`. Skills require code execution, so whenever `container` lists a Skill, the same request must also carry the code execution tool. The entry has a `type` with a version suffix and the name `code_execution`:

```python
tools=[{"type": "code_execution_20260521", "name": "code_execution"}],
```

The third argument is `model`, and the choice is constrained: it must be a model that supports the code execution tool. We follow Anthropic's introductory examples, which set `model="claude-opus-5-6"` and `max_tokens=16000`. If you propose another model, confirm its code execution support first.

Once you are comfortable with those arguments, come and find me, and we will go through the file ID and download stages together.